`slack_workspace_claimed` is an activity type in the Claude Compliance API's activity feed, which is listed with `GET /v1/compliance/activities`. It records that a Slack workspace or a Slack Enterprise Grid organization was connected to the organization for Claude in Slack. The response object is named `SlackWorkspaceClaimed`. It carries a `slack_team_id` string and an optional `scope` field, which is a string or null. It also includes an `actor` and the optional fields `id`, `created_at`, `organization_id` and `organization_uuid`.